**AI changes so fast that I worry anything I learn now will be stale soon. Is the AI Fluency Framework going to go out of date?**

The framework is designed to remain relevant as AI systems continue to evolve. The Claude Academy course that teaches it, "AI Fluency: Framework and Foundations", presents the four competencies known as the 4Ds (Delegation, Description, Discernment, and Diligence) as a lasting framework to guide your work with these systems while the technology changes.

The course still leaves room for the framework to grow. One of its suggested conversations with Claude explores how the framework might evolve as AI capabilities advance and which new competencies might become important in the future.